**On a Mac, no `sha256sum`, need the digest for a customer's EFS bucket. How?**

Swap in `shasum -a 256` for `sha256sum` in this bash or zsh command:

```bash
printf %s 'anthropic-efs:<OrganizationId>:<UserProfileId>/<BucketName>' |
  sha256sum | cut -c1-20
```

The output is `RoleDigest`, a parameter of the Enterprise Frontier Safeguards (EFS) CloudFormation template: 20 characters, each a digit or a lower-case letter from a to f. It belongs to one combination of organization id, user profile ID and bucket name. Because your bucket has a `UserProfileId`, computing it with this command is mandatory. For a bucket with no user profile ID, either drop `<UserProfileId>` and the colon before it, or take the value from the Claude Console. Check the inputs carefully, because Anthropic cannot find the roles under any other value.